How long does a transcript last in Claude Managed Agents (beta)? It persists until the developer deletes it. The resource behind the transcript is the session, a long-running interaction that is stateful. This behavior is stated together with the product's zero data retention (ZDR) status, which is not eligible apart from self-hosted Managed Agents under Legacy ZDR. `/v1/sessions` is among the endpoints to which that status applies.